**`ttl_hours` and deprovisioning**

`ttl_hours` is the Claude apps gateway setting that bounds how long a deprovisioned user's session lasts. When a user is disabled and the identity provider (IdP) refuses that user's next refresh, their Claude Code session, signed in through `/login`, expires within `ttl_hours`. The bound depends on the IdP refusing the refresh.